**What shape should a successful tool result have in the Claude API?**

*My Python tool function ran fine and returned its data. How do I package that for Claude?*

Build a tool result block, a dictionary with four fields:

```python
tool_result_block = {
    "type": "tool_result",
    "tool_use_id": tool_request.id,
    "content": json.dumps(tool_output),
    "is_error": False
}
```

The `type` is `"tool_result"`. The `tool_use_id` takes the `id` of the tool use block in which Claude made the request, called `tool_request` here. For `content`, serialize your function's return value, `tool_output`, with `json.dumps`. Setting `is_error` to `False` marks the call as successful. The finished block then goes back to Claude in a user message, together with results for any other tools requested in the same response.